**Q: Could you give me some actual shell commands for testing my Zoom webhook endpoint, and tell me what a healthy result looks like?**

The webhooks preflight runbook in the Zoom plugin (Anthropic's knowledge-work-plugins repository) offers these:

```bash
curl -sS -i "https://your-domain.example/webhook"
pm2 logs your-service --lines 100
curl -sS -i "https://your-domain.example/health"
```

The first command checks reachability, and you substitute your own webhook route. The second shows service logs while you send test events; replace it with the equivalent for your runtime, whether pm2, docker or systemd. The third is a basic health check, used if such a route is available. A healthy result has three signs: the endpoint is reachable over HTTPS, events appear once, and responses are consistently 2xx.